# Troubleshooting the remote Microsoft 365 connector in Claude Desktop on 3P

These entries cover the Microsoft 365 connector that Anthropic hosts.

### The configuration is deployed, but a user can't use the connector
Deployment does not sign anyone in. The user has to open **Plugins** in Claude Desktop and select **Add** beside Microsoft 365, listed under **From your organization**. The tenant's sign-in page opens in the browser, and the connector becomes usable in conversations once the user consents.

### Sign-in or the connection fails on the corporate network
Confirm outbound HTTPS to `login.microsoftonline.com`, which handles Microsoft Entra sign-in, and to `microsoft365.mcp.claude.com`, the connector service (or your deployment's own hostname). Both are required in addition to Claude Desktop's base egress hosts. A block on `graph.microsoft.com` from user devices is not the cause, since Graph is called by the connector service from Anthropic's infrastructure.

### The host is allowed and the connection is still blocked
Look for filtering by application on the firewall or secure web gateway. Equipment of that kind may label the connection as Model Context Protocol (MCP) traffic and drop it regardless of the host rule. Allow MCP traffic to the connector service's host.

### Reading works, but nobody can write
If the tenant approved the connector before Anthropic added write scopes, it remains read-only until those scopes are approved. Open **M365 MCP Server for Claude** under **Enterprise applications** in the Entra admin center and compare its **Permissions** page with the eight write scopes: `Calendars.ReadWrite`, `ChannelMessage.Send`, `Chat.Create`, `ChatMessage.Send`, `Files.ReadWrite.All`, `Mail.ReadWrite`, `Mail.Send`, and `MailboxSettings.ReadWrite`. Decide who should write before approving them, because tenant-wide approval covers every remote connector user.